**Q: My key has the write scope and it's organization-level, yet creating a Claude Tag Bundle still gives 403. I thought 403 always meant a bad key?**

Not here. The beta Create Bundle endpoint of the Claude Tag API, `POST /v1/organizations/claude_tag/bundles`, also returns HTTP 403 because of how the organization is set up. Read `error.details.error_code` to see which case applies:

- `claude_tag_writes_not_enabled` means changes through the Claude Tag API are not enabled for the organization.
- `compliance_configuration_restricted` means the organization's compliance configuration does not let Claude Tag store anything new.
- `remote_sessions_not_enabled` means remote sessions are not enabled for the organization.

All three describe organization settings, not the scopes on your API key.